**Runbook: a self-hosted sandbox worker on Claude Platform on AWS**

This runbook covers Claude Managed Agents sessions that use a self-hosted environment on Claude Platform on AWS, the Anthropic-operated platform on AWS.

**Confirm the platform.** Self-hosted sandboxes are in beta on the first-party Claude API and Claude Platform on AWS and nowhere else. Amazon Bedrock does offer Managed Agents in beta, with a different SDK client and fewer features, but it has no self-hosted sandboxes. Google Cloud Vertex AI and Microsoft Foundry support neither feature.

**Give the worker the right credentials.** On Claude Platform on AWS the worker authenticates with IAM/SigV4 or an AWS-Console API key, plus `AnthropicSelfHostedEnvironmentAccess`. Console environment keys do not work on this platform, so check the key type first when a worker cannot authenticate.

**Leave memory stores off these sessions.** On Claude Platform on AWS, a session on a self-hosted environment cannot attach a memory store.

**Avoid the work list endpoint.** Monitoring scripts should not call this route, which the platform does not support:

```
GET /v1/environments/{id}/work
```

The other work endpoints are supported.

**Set up tracing.** OpenTelemetry tracing comes in two kinds, both in beta. SDK spans are emitted inside your application by the SDKs and are available on all five platforms named above. API spans cover the Messages API and Managed Agents and are sent to destinations, and only the Claude API and Claude Platform on AWS have them. On Claude Platform on AWS, add a destination in the Console or through Amazon's gateway with SigV4 and IAM. On the Claude API, the Admin API or the Console does the job.